If the redirect URI registered at an identity provider names `localhost`, Claude Desktop on third-party (3P) can be told to use that host for the sign-in callback. That is the only situation in which `localhost` should be chosen. The other permitted value is the loopback address `127.0.0.1`, which appears in URIs of the form `http://127.0.0.1:<port>/callback`. The choice is made with the `redirectHost` enum inside the `inferenceIdpOidc` object, available since version 2.7032.0.